**Where do I find the spec and SDK for building interactive UIs over MCP? Are they in separate repos?**

They share one repository. MCP Apps, the official Model Context Protocol extension for interactive user interfaces, keeps both its extension specification and its SDK in the GitHub repository `modelcontextprotocol/ext-apps` (https://github.com/modelcontextprotocol/ext-apps). The specification sits under the `specification` directory of that repository.

The SDK package is named `@modelcontextprotocol/ext-apps`, so the package name mirrors the repository name with an `@` in front. The MCP Apps Working Group maintains both the specification and this SDK, which means you only need that one location to read the rules and get the code.